When each department needs a dashboard it can keep current on its own, the approach is for the team to connect its own data and shape the views around the metrics it really follows. That capability appears under the name "Self-service reporting" in the Claude Marketplace listing for Base44, an app-building platform powered by Claude for internal apps.